**An approved profile works anywhere, right?**

*My understanding is that once Anthropic approves our app-wide Enterprise Frontier Safeguards profile, the ID is ours to use in any setup, including one built on a bucket that someone else holds. Correct?*

No. A whole-application user profile for Enterprise Frontier Safeguards (EFS) on Claude Platform should be used only with the key and bucket that you hold. Holding them is one of the two conditions for this path; the other is answering No to the question about your end users. Together they are what let one profile cover the application without the eligibility check or eligibility mark. Keep the profile away from any other key or bucket, including the one you describe.